A laptop trial convinced the team behind a fleet-maintenance dashboard that Claude can call their private tools, and they now need something fit for production. The quickstart for MCP tunnels on Claude Platform is meant for local testing, with manually provisioned credentials. The feature, which is in research preview, has two production deployment options.

Docker Compose gives a hardened single-host deployment, and it works with or without programmatic access. It suits a team that runs the tunnel stack on one machine.

Helm gives a Kubernetes deployment with automatic credential management. It suits a team whose services already run on a cluster.

This team has a single server in its depot office and no Kubernetes, so the hardened Docker Compose deployment fits. A sister company with a cluster would choose Helm.